The Code Modernization plugin for Claude Code lays out its commands as a numbered path: `modernize` (step 0), `modernize-preflight` (1), `modernize-assess` (2), `modernize-map` (3), `modernize-extract-rules` (4), `modernize-review` (4b), `modernize-brief` (5), the build with `uplift`, `transform` or `reimagine` (6), `modernize-verify` (7) and `modernize-harden` (8). Each step stands alone, so the user can stop and review after any of them.